The sensitivity line is a fixed warning in the Claude for Manufacturing plugin that follows every line reporting the URL of the Quality Register, the plugin's dashboard of nonconformance reports. Its text is: "Internal: it lists customer names and notification deadlines. Check who you share it with." It comes after the run's dashboard line, whether that line says the register was updated or created.